**`API_FORCE_IDLE_TIMEOUT` in Claude Code**

`API_FORCE_IDLE_TIMEOUT` controls Claude Code's body idle timeout, a 5-minute default timer that aborts a response when no bytes arrive, counting the wait for response headers. A value of `0` turns the timeout off, and `1` turns it on for every provider. The event-level and byte-level streaming watchdogs, which abort on missing events and missing bytes, run independently of this variable. A stream can therefore pause past their thresholds only if they are raised or disabled as well.

```bash
export API_FORCE_IDLE_TIMEOUT=0
```